The model catalog of Claude Platform on AWS spans four families, each in several versions:

| Family | Versions |
| --- | --- |
| Claude Fable | 5.2, 5.1, 5 |
| Claude Opus | 5.6, 5.5, 5, 4.8, 4.7, 4.6, 4.5 |
| Claude Sonnet | 5.6, 5.5, 5, 4.6 |
| Claude Haiku | 5.5, 4.5 |

Claude Opus 4.5 is still listed as available but is marked deprecated.